Legacy ZDR is a legacy zero data retention arrangement with Anthropic. Claude Opus 5 is available under it. Claude Fable 5.2 (`claude-fable-5-2`) is not, unless Anthropic expressly authorizes it, because Claude Fable 5.2 requires 30-day data retention. On the Claude API, a request for this model from an organization or workspace that lacks 30-day retention returns a 400 `invalid_request_error`.